Certificate Maker is a plugin in the Claude marketplace, listed at claude.com/marketplace/plugins/certificate-maker. It takes a list of names and turns it into certificates to print. Each person on the list gets one finished page, and every page uses the same design. A certificate carries the reason it is given, the date, and lines to sign on.